**A dependency helper that needs to know this spring's releases**

Users of a package upgrade assistant ask about library versions published in April 2026. Its developer assumes the model billed for cybersecurity research must also know the most recent events, and leans toward Claude Mythos 5.

The date to compare is the reliable knowledge cutoff, the point through which a model's knowledge is most extensive and reliable. For Claude Mythos 5 it is Jan 2026, and its training data cutoff is Jan 2026 too. Other models reach further:

- Jun 2026: Claude Fable 5.2, Claude Haiku 5.5
- Oct 2026: Claude Opus 5.6, Claude Sonnet 5.6

April 2026 falls after the Claude Mythos 5 cutoff and before all four of the others. Those four match this need better, and Claude Mythos 5 additionally requires verification through one of Anthropic's programs.